A session's `initial_events`, the events passed at session creation in Claude Managed Agents (beta), excludes several event types. `user.tool_confirmation`, `user.tool_result` and `user.custom_tool_result` respond to an agent turn, and no turn exists yet, so they aren't accepted. `user.interrupt` is excluded because there is no turn to stop. `system.message` isn't accepted either, which differs from the `initial_events` field on a scheduled deployment.